`usage.cache_read_input_tokens` on a Claude API response counts the tokens served from the prompt cache. When it stays at zero across repeated requests that should share an identical prefix, a silent invalidator is at work: something changes the prefix without raising an error. Caching is a prefix match, so any byte change invalidates everything after it. In Python code, the typical culprits are `datetime.now()` or a UUID in the system prompt, unsorted `json.dumps()` output, and a tool set that varies between requests.

```python
print(response.usage.cache_read_input_tokens)  # 0 on repeated requests: look for an invalidator
```